**Two Claude calls around one vector search**

Retrieval-augmented generation (RAG) means fetching relevant text from a data store and giving it to a model along with the question. The Claude Cookbook's Pinecone RAG tutorial, a Python notebook published on February 18, 2024 and written for claude-2.1, applies the technique to more than 10,000 Amazon product descriptions held in a Pinecone vector index. It uses Claude at two separate points.

The first call comes before the main retrieval. Claude receives the shopper's question and is asked for five very diverse search keywords, returned as JSON with a single property named `keywords`. The notebook stores that JSON text in `keyword_json` and converts it into an ordinary Python list:

```python
import json

data = json.loads(keyword_json)
keywords_list = data["keywords"]
```

The keywords exist to improve retrieval. A single search on the user's raw question gives good matches, but the tutorial goes further. Every keyword gets its own embedding (a numeric vector representing the text) and its own query against the index, and all the matches are pooled. The search therefore covers more varied ground and brings back more relevant product descriptions.

The second call comes after retrieval. Claude is given the pooled descriptions and the original question, not the keywords, and writes the answer. That prompt closes with the sentence "Do not reference the search results in your answer." In the notebook's sample run, the question asks what gifts would get a daughter more interested in science. The claude-2.1 reply recommends hands-on kits, such as a beginner chemistry set, a magnet set or a crystal growing kit for a younger child, and it never mentions that anything was retrieved.